**Can key housekeeping for a Claude organization be automated, and will the output contain live secrets?**

It can be automated, and the output holds no usable secrets. The Admin API has endpoints for organization admins who automate the management of API keys, including List API Keys and Retrieve API Key. In place of a key's secret, they return a partly hidden hint. The full secret is never returned.

The endpoints do show a key's state. A disabled key has the `status` value `"inactive"`, a re-enabled key has `"active"`, and a deleted key still appears in List API Keys with `status: "archived"`. Leave the `anthropic-workspace-id` header out of these calls, because Admin API requests refuse it.